**Saving the TXT value in Claude domain verification**

The TXT value for Claude domain verification is the string published in DNS to prove domain ownership for single sign-on (SSO). Save it before leaving the setup screen. Once the domain shows as Pending, the admin console does not display the value again. An administrator who loses it must remove the domain and re-add it, and that action generates a new value.